**So my analyses vary a lot from one job to the next, and a rigid layout would get in the way. How do I give a skill a format without locking it down?**

Use the flexible form of the Template Pattern, which the skill-creator skill's output-patterns.md reference in anthropics/financial-services recommends when adaptation is useful. The template is presented as a default, and its placeholders invite changes. The reference's sample reads:

```markdown
## Report structure

Here is a sensible default format, but use your best judgment:

# [Analysis Title]

## Executive summary
[Overview]

## Key findings
[Adapt sections based on what you discover]

## Recommendations
[Tailor to the specific context]

Adjust sections as needed for the specific analysis type.
```

The opening line, the two adaptive placeholders and the closing sentence each give Claude permission to fit the report to the analysis at hand.